# Worked example: pricing and capping a Claude Approvals policy

A team uses Claude Approvals, the GitHub check that reports who still has to approve, with this rule in `.claude/approvals.yml`:

```yaml
rules:
  - purpose: "A change takes two people. When Claude's review passes, one is enough and Claude approves."
    paths: ["**"]
    verdict: { claude: comments, seats: 2 }
    override:
      - { if: "claude/code_review = pass", verdict: { claude: approves, seats: 1 } }
```

The `if` condition names `claude/code_review`, so a Code Review can be billed when a pull request opens and again at each push. A pull request that is opened and then pushed to three times can mean four billed reviews. Listing the name under `advisory` has the same exposure. Rules can read other classifiers too: for `claude/diff` and custom ones, every run that calls a model is billed, and a custom classifier's `budget` key limits each run.

The team's Owner opens **Organization settings > Usage**, where any of three limits can be set:

| Limit | Covers | Where |
| :- | :- | :- |
| Usage credits | Approvals | The organization's spend limit |
| Code Review | Policy reviews plus Code Review's other reviews | **Services**, **Claude Code Review** row menu, **Edit spend limit** |
| Classifier runs | Classifier runs | **Services**, Approvals row menu, **Edit spend limit**; none at first |

The **Claude Code Review** row can begin uncapped. Where it shows a dash, a monthly limit is set automatically at a policy's first billed review and can be changed once the amount shows. This team enabled Code Review before writing its policy, so the row has no limit until the Owner sets one. Reseller-billed organizations ask their reseller instead.

If Code Review reaches its organization or repository limit, checks that need Claude's review can stop passing until the limit is raised or resets.